Priya maintains a Python deployment agent with a check that refuses risky shell commands. One afternoon the check crashed on an unexpected input, and the command wasn't refused.

She built the check as a hook in the Claude Agent SDK: a callback that runs on an agent event, here `PreToolUse`, which fires before a tool call. What she saw is the default. On most events, when a callback throws or returns output that fails validation, the action goes ahead. A crashed `PreToolUse` guard lets the tool call reach the normal permission flow.

The failure is reported, though. Her app receives an `SDKInformationalMessage` warning whose `tag` is `hook_callback_failed`, and in Python she reads `tag` from `SystemMessage.data`. To make the crash block the call, she can set `on_failure="block"` on the matcher, which requires Python Agent SDK v0.2.177 or later.